If all of an organization's workspaces lose Cyber Verification Program (CVP) access in Claude Console after more users are added, the seat count is worth checking. Exceeding the tier's limit removes access from every workspace until usage falls back within it. Organization admins are part of the total, since each one takes a seat. The Console displays the number of seats in use for the tiers this covers, Red Team Access and Specialized Access.